**Unchecked citations, accidental waiver and unconfirmed actions**

Three risks in contract work each have a matching safeguard in one claude-for-legal plugin. To show which citations still need checking, each one carries a tag for its source, marking those that came from a research tool. To avoid waiving privilege by accident, privilege markers are applied conservatively. To keep filing, sending or executing from happening unapproved, those consequential actions wait for explicit confirmation. Anthropic's README for the Commercial Counsel plugin (`commercial-legal`) lists all three.